**Disabling parallel tool use and disabling tool calls in the Anthropic TypeScript SDK**

Disabling parallel tool use and disabling tool calls are two separate features of the Anthropic TypeScript SDK (anthropic-sdk-typescript), added in different releases. Support for disabling parallel tool use came in version 0.28.0, released on 2024-10-04. Support for disabling tool calls came later, in version 0.39.0, released on 2025-02-28.